**Q: I'm new to the code execution tool. After Claude runs some code, how do I see what it printed, whether it worked, and any files?**

All of that sits in the `code_execution_result` block of the Claude Messages API response, which appears as the `content` of a `code_execution_tool_result` block. It has `stdout` and `stderr` as strings, a numeric `return_code`, and a `content` array of `code_execution_output` blocks, each carrying a `file_id`:

```json
{
  "type": "code_execution_result",
  "stdout": "42\n",
  "stderr": "",
  "return_code": 0,
  "content": [{"type": "code_execution_output", "file_id": "..."}]
}
```

Read printed output from `stdout`, error output from `stderr`, and file identifiers from the `content` array. One exception applies: if the code called the web search tool, you get an `encrypted_code_execution_result` block instead.